**How Claude Code reaches your databases, APIs, and tools**

Access to a database, an API, or another tool that you work with comes to Claude Code through a server that speaks a shared integration standard. Hundreds of outside tools and data sources are reachable this way. The standard is open source, it covers AI-tool integrations, and its name is the Model Context Protocol (MCP). The servers that implement it are called MCP servers.